A genealogy site's engineer has drafted a payload full of role names, hoping to ask Anthropic whether the company's new Amazon S3 bucket is configured correctly. No payload is needed.

For customer-owned storage in Enterprise Frontier Safeguards (EFS, in beta), the Admin API's activate request has no body. In Python it takes the ID of the External Storage, Anthropic's record of the bucket:

```python
client = anthropic.Anthropic()

storage = client.beta.organization.external_storage.activate(
    "estrg_01SDCCSbTxrXDpWc1phhtcfK"
)

print(f"status: {storage.status.type}")
```

Anthropic runs its checks while the request is in flight, and `storage.status.type` holds the resulting status, which is `available` when everything passes.

One failure needs its own handling. When Anthropic refuses the bucket's AWS account ID, bucket name, or region, the request returns a 400 error that has no `error.details.error_code`. Show the error's `message` instead, because it says what to do.